A rider reports that a city transit app's Claude assistant described a detour using last season's format. The on-call developer sees an instruction folder that might be involved, but cannot tell what it is for, whom to contact or which release is live.

Three fields in an internal registry of Agent Skills (directories holding `SKILL.md` and bundled files) cover exactly these gaps. **Purpose** states the workflow the Skill supports, such as writing detour notices. **Owner** identifies the team or individual responsible for maintenance, such as the service-alerts team. **Version** records the version that is currently deployed.

The organization maintains this registry itself and documents purpose, owner and version when it deploys a Skill through the Skills API. With production requests pinned to a specific version, the Version field has a definite value to record. A full entry also lists Dependencies and Evaluation status.